**Before we commit to running Managed Agents in a self-hosted environment on Claude Platform on AWS, what do we give up?**

Two restrictions come with self-hosting on Claude Platform on AWS, the Anthropic-operated service reached through AWS infrastructure.

The first concerns memory stores. A session on a self-hosted environment cannot attach one, and a request that tries is rejected at session create. Sessions in cloud environments attach memory stores as usual.

The second concerns worker credentials. Console-generated environment keys don't work against the AWS endpoint. A self-hosted worker authenticates with IAM/SigV4 (AWS request signing) or with an API key from the AWS Console, plus the `AnthropicSelfHostedEnvironmentAccess` managed policy.

The 6-hour limit on autonomous running before reauthentication is a different matter: it is a Managed Agents session limit on this platform, not a self-hosting restriction.